`mcp_tool_result` is a content block type that the Claude beta Messages API (POST `/v1/messages`) accepts inside `messages`, and it holds the result of an MCP (Model Context Protocol) tool. Two fields are required: `type`, set to `"mcp_tool_result"`, and `tool_use_id`, a string. Three more are optional: `content`, the boolean `is_error`, and `cache_control`. The schema name of the object is `BetaRequestMCPToolResultBlockParam`.

```json
{
  "type": "mcp_tool_result",
  "tool_use_id": "TOOL_USE_ID",
  "content": "3 open tickets found",
  "is_error": false
}
```